Your own certificates can be used with an MCP tunnel in Claude Enterprise in place of ones created by the tunnel stack's setup component. In that arrangement a setup token, the credential that lets the setup component add, view, and revoke the tunnel's CAs, isn't needed. Maintenance differs too, so the upkeep steps written for setup-created certificates shouldn't be assumed to carry over.